**cURL: `project_ids[]` with a single `organization_ids[]` value**

`project_ids[]` lists the remote sessions of a project in Claude's new projects experience through the Claude Compliance API (Claude Enterprise only):

```bash
curl --fail-with-body -sS -G \
  "https://api.anthropic.com/v1/compliance/apps/sessions/remote" \
  -H "x-api-key: $ANTHROPIC_COMPLIANCE_ACCESS_KEY" \
  -H "anthropic-version: 2026-10-21" \
  --data-urlencode "organization_ids[]=91012d09-e48b-438e-a489-1bebfd8fa6f9" \
  --data-urlencode "project_ids[]=chan_01Hq7ZkXw3Tn5vB8mRc2LdPy"
```

The request must cover exactly one organization, or it returns a 400. If the Compliance Access Key can read several, pass the project's `organization_uuid` as the only `organization_ids[]` value.